The ticket reads "make the agent stop paying to reread its instructions." It lands on an engineer whose moving company runs a quote-building agent on Claude Managed Agents, and she expects to spend the afternoon marking up prompts as she did for a Messages API project.

No markup is needed. Prompt caching, which reuses already processed prompt prefixes to cut cost and latency, is always on in Managed Agents. The `cache_control` opt-in belongs to the Messages API. Cache entries in Managed Agents have a 5-minute lifetime by default, and she can confirm activity by opening a session's usage, where cache reads and writes appear.

Prompt caching on Managed Agents has Beta status and covers all models. It is offered on the Claude API, Claude Platform on AWS, and Claude Models on Google Cloud (Anthropic managed).